A tutoring company closes its books each June, not each December, and its owner is unsure which months a "so far this year" figure includes. In Anthropic's small-business plugin, the tax-season-organizer skill addresses this for Xero users. According to the skill's Connector Query Guide, the Xero tool `get_organisation_financial_year` returns the organisation's year end. The Xero quarterly path was built for a US organisation on a calendar year. A non-calendar year end, like this company's, changes which months "YTD" (year to date) covers. For that reason the skill tells Claude to resolve the dates once and to say which basis the estimate is on, so the owner can see what period the number reflects. The guide also says to confirm each Xero quarterly tool name before the first live run.